A network administrator at a furniture retailer needs to add a new warehouse's address range to those the company allows for Claude. His draft request contains only the warehouse range, and he assumes that it will be appended to the existing ones.

That draft would drop every other range. Replace IP Allowlist, in the Claude API beta reference, replaces the organization's IP allowlist with a new list in one atomic write, and ranges that the request leaves out are removed.

```
GET  /v1/organizations/ip_allowlist
POST /v1/organizations/ip_allowlist
```

He should retrieve the current list with the `GET` call, add the warehouse range, and send the complete list with the `POST` call. The replacement does not turn enforcement on or off, so the allowlist stays enforced or unenforced just as it was before his write.